**Is a bare `break` enough to bail out of the Claude Python tool runner before a tool fires?**

It does half the job. Leaving the loop stops the function from running, but the call stays pending, so call `runner.close()` first:

```python
for message in runner:
    if looks_unsafe(message):  # your own check
        runner.close()
        break
```

Don't swap this for `runner.append_messages(message, tool_results)`. In the Python SDK's tool runner (beta), appending your own results does not prevent execution, and the function runs regardless. If you want the conversation to carry on after a refusal instead of ending, put the check inside the tool's function and return a "user declined" result from there.